PROTAC discovery is the first historical example in the Adversity Response Planning skill of Anthropic's Bio-Research plugin. As the skill tells it, the original plan was to create molecules to degrade a specific kinase, but they didn't work for the intended target. The upgrade was to test them systematically across the kinome. That work mapped the degradable kinome and showed that target engagement does not equal degradation. The skill judges the outcome more influential than if the original plan had succeeded.